**Q: Claude Enterprise says "The encryption key couldn't be added." Since this stuff is one-shot, have I lost my chance?**

You can try again. Clicking **Add** for a customer-managed encryption key (CMEK) on Claude Enterprise starts a check that can take up to 30 seconds. **The encryption key couldn't be added.** means you should find the cause and retry. The fixes for AWS KMS cover a failed **Add**, and it's worth confirming that the key policy contains the **Organization ID for the key policy** from the dialog.

Success looks different: **Encryption key configured.** appears, and you click **Done**. From then on the key can't be removed from the organization or replaced, and it's the only key the organization can have.